A bakery chain's stock assistant uses Claude with an inventory lookup tool, and the back-room display expects every answer to begin with "Stock check:". In late 2024 the developer requested that opening in the prompt and, as a fallback, glued the label onto replies with string code.

Prefilling is the technique that suits this: the developer supplies the beginning of Claude's response, and Claude continues from there. The catch was the inventory tool. The Claude API gained the ability to prefill Claude's response when using tools on January 15, 2025. From that date, the stock assistant's request could include its lookup tool and also provide "Stock check:" as the start of the response, with no need to choose between tool use and a prefilled opening.